**How to tidy a sales workbook and carry the work into other Microsoft 365 apps**

These steps use Claude for Excel, the add-in that brings Claude into Excel on Pro, Max, Team, and Enterprise plans.

1. **Save your conventions once.** In the add-in sidebar, open Settings and find the Instructions field. Whatever you write there applies to every conversation in Excel. Typical entries are formatting rules such as "format numbers with thousand separators" or "always bold column headers", currency or locale preferences, and background about your workflow that you would otherwise repeat.

2. **Ask for spreadsheet operations directly.** Claude for Excel carries out native Excel operations when you request them. It can sort, filter, edit pivot tables, apply conditional formatting, and create data validation dropdowns. You might ask it to sort the orders by date, apply conditional formatting to the margin column, and add a dropdown to the region column. Macros, VBA operations, and data tables are not supported.

3. **Keep the conversation going in other apps.** Claude for Excel shares context with Claude for PowerPoint, Word, and Outlook. One conversation can therefore cover your open workbook, presentation, document, and inbox.

4. **Set up the other apps separately.** Shared conversation context does not mean shared Instructions. The Instructions you entered in step 1 apply only to Excel, and they are separate from any you set in PowerPoint or Word. If a preference matters in a presentation or a document too, enter it in that app's Instructions.

5. **Review the changes** to the workbook before you finalize it.